Asking Claude about a single area of a shared brainstorming board, such as a few notes from a retro, starts with a selection: the user drags a box around the part in question. Anthropic describes this gesture as the way to ask about one portion of a board in Claude Whiteboards, the beta feature listed under Artifacts in the Claude changelog on November 10, 2026.